A Claude Enterprise member who cannot publish or share an artifact, create a public link, export a session transcript from Claude Desktop, or upload files from a Claude Code session to their Claude account may be in an organization that blocks these outbound features. The same block stops feedback, bug reports, ratings, surveys, and crash and error reports to third-party tools. OpenTelemetry export still works but falls outside Anthropic's Business Associate Agreement (BAA). This behavior comes from the HIPAA configuration, applied to Claude Code (local mode) and Cowork (local mode).